A strategy consultant has to brief a pharmaceutical client on its rivals. She needs to know what each competing company is developing, and she wants to show the picture visually instead of handing over a long table.

Two capabilities of the AdisInsight connector for Claude fit the job. The first is analyzing competitive landscapes by company portfolios, meaning the set of products each company holds. The second is generating interactive charts, which visualize pipeline distributions (how drugs in development are spread out) and trial landscapes (the overall picture of clinical trials).

She can therefore begin with the company portfolios to see who competes with her client, then generate charts of pipelines and trials for the briefing. The connector, powered by Springer Nature, includes the tools `search_drug_companies`, `search_trial_companies` and `generate_chart`.